`whiteboard:update:share_setting` is the granular OAuth scope tied to the Zoom endpoint "Update whiteboard share setting". In granular-scopes.md, the reference shipped with the partner-built Zoom plugin in Anthropic's knowledge-work-plugins repository, that endpoint is the only entry in the Whiteboard Settings table, and it lists two scopes: `whiteboard:update:share_setting:admin` and the unsuffixed `whiteboard:update:share_setting`.